**Q: Does signing out a Claude Enterprise member stop their Claude Code cloud jobs and scheduled automations?**

No, those continue. After the beta Admin API request `POST /v1/organizations/users/{user_id}/sign_out`, Claude Code cloud sessions keep running, whether they run on Anthropic's infrastructure or in one of your self-hosted environments. Work that is in progress when you send the request, or that begins shortly afterward, can fail, but the session itself carries on.

The person's routines that run on a schedule or on GitHub events also keep starting new sessions. Switching to the **Sign out everywhere** action on the Members page of claude.ai organization settings changes nothing here, because it leaves these running too.